Finding competitors, spotting keyword gaps and auditing a site for issues are tasks that Claude can carry out through a marketplace plugin, along with retrieving real ranking data. That data is drawn from a full search index and from live Google SERPs, meaning search engine results pages. The claim comes from the listing for OpenRush and applies when OpenRush is connected to Claude.